Anthropic's "The enterprise guide to securing coding agents" (November 23, 2026) breaks the defense of an AI agent into three components. The first is the model, which is probabilistic. The second is the environment around the model, which sets a hard ceiling. The third is a set of external checks on inputs coming in and on actions going out. The guide says that as agents do more, technical and security leaders must mitigate risks like prompt injection and privilege abuse with layered controls such as checked permissions and bounded environments.